**Q: Self-hosted sandbox, Claude Managed Agents, memory store attached. How does the data get in, and what happens to edits?**

The worker handles both directions. When a Claude Managed Agents session in a self-hosted sandbox attaches memory stores, the worker downloads each store into the sandbox and then syncs changes back. Anthropic's August 19, 2026 Claude changelog names three workers that do this: Python, TypeScript, and Go. A session that attaches more than one memory store has every one of them downloaded, since the workers handle each store. Changes made to a store inside the sandbox don't stay only there, because the worker syncs them back.